`limit` is an optional query parameter of List RBAC Role Permissions, the beta Claude API endpoint that lists the permissions an RBAC Role grants in a Claude Enterprise organization. It is a number that sets how many items come back on each page. The default is `20`, the minimum is `1` and the maximum is `1000`. This request asks for 100 permissions per page:

```
GET /v1/organizations/rbac_roles/{rbac_role_id}/permissions?limit=100
```

Only Claude Enterprise organizations have access to the RBAC Roles API.